Custom retention timelines on the Claude Enterprise plan

Custom retention timelines are an option for Claude Enterprise plan customers. They let the customer set how long the organization's data is retained. The option comes on top of chat deletion, which both Team and Enterprise users have and which removes a conversation from the history visible in the product. Anthropic names Enterprise plan customers as the ones who can set these timelines.